**What does one entry in a telemetry destination's workspace list look like?**

*Could someone paste a sample? I'd like to know which fields to expect per workspace from the Claude API.*

This is the example 200 response for List Telemetry Destination Workspaces (`GET /v1/organizations/telemetry_destinations/{destination_id}/workspaces`), with placeholder values:

```json
{
  "data": [
    {
      "created_at": "2019-12-27T18:11:19.117Z",
      "telemetry_destination_id": "telemetry_destination_id",
      "type": "telemetry_destination_workspace",
      "workspace_id": "workspace_id"
    }
  ],
  "next_page": "next_page"
}
```

The example entry in `data`, a `TelemetryDestinationWorkspace`, shows four fields. `created_at` is a timestamp, `telemetry_destination_id` and `workspace_id` carry the two IDs, and `type` is set to `"telemetry_destination_workspace"`. Entries arrive newest first, and `next_page` beside the array is the cursor for the following page.